A citation instruction in the prompt is how a developer gets sourced legal summaries from Claude. The prompt asks Claude to include accurate citations for all legal points it references. With those citations present, legal professionals can more easily review the summary and verify its information. Proper attribution is crucial in legal summaries because it supports credibility and compliance with legal standards.